**Q: What are "business services" in PagerDuty, and can I ask the API which ones are affected right now?**

Business services are business-level, stakeholder-facing groupings, as the pagerduty-api skill in Anthropic's claude-tag-plugins repository describes them. The collection is managed with `GET` and `POST` on `/business_services`, and a single business service with `GET`, `PUT` or `DELETE` on `/business_services/{id}`.

For the question of what is affected at the moment, call `GET /business_services/impacts`, which returns the current impact state for business services. A related endpoint, `GET /status_dashboards`, lists the status dashboards that have been configured.